**Claude Code as an effort multiplier**

Claude Code works best as an effort multiplier. The phrase means that the quality of its results depends on what you put in: the more context and structure you provide, the better the outcome. Two effective workflows apply this idea. The planning-first workflow and the test-driven development workflow both begin by feeding Claude the files relevant to a feature, and both hold off on code until a thinking step is done.